A support inbox tool built on Claude Sonnet 4.5 starts the model's reply for it in three places. An opening brace forces JSON, a first word skips the "Sure, here's…" introduction, and an agreeable opener avoids needless refusals on refund questions. These are prefills, partial final assistant turns, and Claude Sonnet 5.6 rejects them with a 400 error.

Each one has its own replacement on the Claude API. For output format, the tool should use structured outputs, where the response follows a supplied schema. When the job is classification, such as labelling a ticket as billing or shipping, a tool with enum fields can be used instead. To drop preambles, the system prompt asks for a direct answer. For unwanted refusals, clear instructions in the user message are usually enough with Claude Sonnet 5.6.

In all three cases, the conversation must end with a user message.